**Q: I think launch-review's default framework can skip the IP, vendor and regulatory checks when nothing has changed on those fronts. Have I got that right?**

Yes, each has an auto-skip condition in the default framework of the product-legal launch-review skill, from Anthropic's claude-for-legal repository. Category 4, IP, covers third-party code or content, open-source license checks and outputs that could infringe. It is skipped if there are no new dependencies and no user-generated content. Category 5, third-party, asks about a new vendor, partner or integration, and is skipped if there are no new external parties. Category 6, regulatory, asks whether the launch touches a regulated sector, audience or jurisdiction, and calls for researching the applicable regimes. It is skipped if the users, sectors and jurisdictions are the same as for the existing product.